**Q: Would switching from an API key to an access token get around the limited sandbox errors?**

No. In a Claude Managed Agents (beta) `limited` cloud sandbox, Claude API access tokens fail in the same cases as API keys. Updating a memory store, for example, already returns 403 with either kind. Other Claude credentials from an organization other than the session's do not help either: they fail on every call listed as restricted. Some of these errors apply now, and the rest reach sandboxes in stages from December 14, 2026, so move restricted calls out of the sandbox.